A school district's reporting lead, Hana, has been asked to tell her colleagues what comes with a data tool they are considering. She needs a plain list of its parts for a short briefing.

The tool is Analytics Agent, Atlan's plugin in the Claude marketplace, and it includes six skills, each meant for a particular kind of task. The analytics-demo skill guides a demo with sample data. The analytics-build skill sets up, resumes or hands off metrics on the user's data, and analytics-ask answers data questions. For testing, eval-generation writes an eval set, a list of questions with known answers, and accuracy-check scores the agent against one. The sixth, analytics-toolkit, holds shared commands that the other skills call for. Hana's list therefore reads: accuracy-check, analytics-ask, analytics-build, analytics-demo, analytics-toolkit and eval-generation.